Pointing the Anthropic Python SDK at a test server and routing its traffic through a proxy takes two settings. The proxy address goes to `DefaultHttpxClient(proxy=...)`, which is then passed as `http_client`. The server address goes either in code, as `base_url`, or in the environment, as `ANTHROPIC_BASE_URL`. This version sets both in code:

```python
from anthropic import Anthropic, DefaultHttpxClient

client = Anthropic(
    base_url="http://my.test.server.example.com:8083",
    http_client=DefaultHttpxClient(proxy="http://my.test.proxy.example.com"),
)
```